A deployment in Claude Managed Agents (beta) is a bundle of everything a session needs, together with the instructions for when and how to start it. The session part holds the agent, the environment, and optionally files, GitHub repositories, memory stores and vaults. Two more fields make it recurring: `schedule`, which sets the cron timing, and `initial_events`, the events that kick off each run.